An unset field and an explicit `false` lead to different results when a Claude API request carries the beta header for fine-grained, unbuffered tool streaming. Unset means the tool is switched to fine-grained streaming; `false` means its parameter values continue to be buffered and validated. The header in question is `fine-grained-tool-streaming-2025-05-14`, and the tool-definition field, which replaces that header, is `eager_input_streaming`.